Under `drop_block`, the Claude API charges nothing for the `thinking` blocks that the preserved-thinking check discards. That check applies to models such as Claude Mythos 5.2 and Claude Haiku 5.5, and it rejects replayed reasoning whose preceding conversation was edited. The cost that can arise lies elsewhere: Claude cannot read the discarded reasoning, so it re-creates it, and that work can increase output tokens. The behavior is opt-in, since the default response to a mismatch is a 400 error.